Jonas develops iOS apps on a Mac and has piled up many git worktrees, the extra checkouts of a repository that he creates for each experiment. One morning Claude Code stops him with a message about size. On macOS it contains one of these phrases:

```
too long for macOS, which limits their total size
```

```
one path in the sandbox's rules is longer than macOS accepts
```

The first concerns a total size that macOS limits, and the second concerns a single path in the sandbox's rules. For either one, follow the fix given in the message itself, such as shortening a path list or removing unused git worktrees. Jonas reads the full text, sees unused worktrees named as the fix, and removes the ones from finished experiments.